**Batch API discount on Claude Haiku 5.5**

Requests submitted through the Batch API receive a 50% discount when they run on Claude Haiku 5.5, and the reduction covers input tokens and output tokens alike. For a prompt of up to 100,000 tokens, the base rates are $0.10 input and $0.50 output per million tokens, so the batch rates work out to $0.05 and $0.25. For a prompt over 100,000 tokens, the base rates of $0.50 and $2.50 become $0.25 and $1.25.